An input check in a car wash franchise's reporting service rejects any Claude organization ID that doesn't start with `org_`. It worked for activity and chat records. Now it throws out every settings response that the service fetches.

The check assumes one ID format, and the Compliance API uses two. In the effective organization settings response from `GET /v1/compliance/organizations/{org_uuid}/settings`, the top-level `organization_id` is a bare UUID:

```json
"organization_id": "91012d09-e48b-438e-a489-1bebfd8fa6f9"
```

It equals the `uuid` that the List organizations endpoint (`GET /v1/compliance/organizations`) returns for that organization. The `org_`-prefixed form belongs to the `organization_id` field on Activity Feed, chat and project records, which shares the name but not the format. The service should validate the settings ID as an unprefixed UUID and match it against `uuid` in the organizations list, which also gives the organization's `name` for the report.